# Configuration review: the Microsoft 365 card against the Entra app registration

The Microsoft 365 connector in Claude Desktop (Claude for Government) depends on two records agreeing: the **Microsoft 365** card on the Config page and the application registered in Microsoft Entra. These review notes check each point and name the symptom a mismatch produces.

**Both IDs present?** A card needs a **Tenant ID** and a **Client ID** before the connector turns on. A member with no such card in effect doesn't see **Microsoft 365** in Claude Desktop. Fill in the card, restart the app, and if it remains absent, look the member up to find which level's card they receive.

**IDs and cloud correct?** Verify both IDs against the application's Overview page, and confirm **Azure cloud** is the cloud that holds the registration. A mismatch yields `AADSTS700016` at sign-in.

**Redirect URIs on the right platform?** They go under **Mobile and desktop applications**. One that is missing, has a different value, or sits under **Web** triggers `AADSTS50011`, whose message states the URI Claude Desktop sent; add or fix that one.

**Every requested permission listed and consented?** **API permissions** must include everything selected under **Access**, plus `User.Read` and `offline_access`. Unapproved permissions cause `AADSTS65001` or a consent prompt, which also appears after **Grant admin consent** if a requested permission was never listed. Add the gaps and grant consent.

**A tool returning a permission error?** Its Microsoft Graph permission isn't approved on the registration. The order is: add it under **API permissions**, select **Grant admin consent** again, then select it under **Access**.